After a phishing email slips through, the head of IT at a regional bank asks how long a vendor should take to correct its detection. One reference point comes from Anthropic's case study on Doppel, a platform that stops phishing and other social engineering attacks. The case study reports that Doppel, working with Claude, creates and tests a detection fix within hours of a miss. The same work once took days, weeks or months. The speed comes from Doppel's self-healing loop, in which Claude diagnoses the miss and proposes a detection change, a separate Claude validator checks that the change generalizes, and a person gives final sign-off. The "within hours" figure covers creating and testing the fix; fixes then reach production in daily releases.